# Decision guide: should this Claude Platform workspace get a customer-managed key?

A customer-managed key (CMEK) is a key under your control that Anthropic uses to encrypt a workspace's data. It is available through Enterprise Frontier Safeguards (in beta) and other access routes. Several effects of attaching one are irreversible, so answer these questions first.

**Are you sure about this particular key?** Once attached, it stays. Detaching isn't possible, and neither is swapping in another key. On Claude Platform, changing keys means creating a new workspace.

**Do you only need rotation?** That is supported. You can rotate the key material inside the same key, so a rotation schedule doesn't force a new workspace.

**Might the workspace move to Legacy ZDR later?** On Claude Platform, a workspace with a key attached can't switch to **Legacy ZDR**. If that move is still under consideration, settle it before attaching.

**Does the application depend on features that a key disables?** A key turns off some features. Anthropic recommends first reading the parts of its customer-managed encryption keys guide that cover what changes with a key, what a key covers, and what revoking a key means.

**Is Access Transparency acceptable for this workspace?** Attaching a key can switch it on, and there is no way to switch Access Transparency off.

**Do you expect revocation to erase data?** It doesn't. Revoking or disabling the key deletes nothing and doesn't reverse reads that took place earlier. A small set of records also remains outside the key. Deleting the key is a separate action, and it can't be undone.